# Incident review: the agent that lost its advisor and started workflow runs

**Summary.** A team moved a Claude Managed Agents (beta) agent on the Claude API from the `coordinator` type to `multiagent_20261001`. New sessions stopped consulting the advisor, the model that gives the primary thread strategic guidance, and one session launched a workflow run (a program that runs many agents in the background) that nobody expected.

**The update they sent.**

```json
{
  "multiagent": {
    "type": "multiagent_20261001",
    "subagents": {
      "type": "enabled",
      "predefined_agents": [
        { "type": "agent", "id": "agent_01J8XkN5uT3vHpLqRfWdY2" }
      ]
    }
  }
}
```

**Causes.** An update that changes the type replaces the entire `multiagent` block, and omitted settings fall to their defaults. The default for `advisor` is disabled. The subagent survived only because it was listed again; without `predefined_agents` the list would have been empty. The defaults for `workflows` and `subagents.inline_agents` are enabled, so the agent gained workflow runs and the ability to define its own subagents. Sending `{"type": "disabled"}` for either in the migration update would have kept it off.

**Why detection was late.** The team checked a session that was already open. Sessions that exist at the time of the update keep their behavior, and only sessions created afterward use the new block.

**Repair.** The agent now had the new type, where an omitted setting keeps its stored value. The follow-up therefore left `subagents` out:

```json
{
  "multiagent": {
    "type": "multiagent_20261001",
    "workflows": { "type": "disabled" },
    "advisor": { "type": "enabled", "model": "claude-opus-5-6" }
  }
}
```

The same rule means that dropping `advisor` from a later update won't remove it. Removal takes an explicit `advisor: {"type": "disabled"}`. The team verified the repair in a newly created session.